How credentials get revoked and how seats get suspended has to be written down by any customer holding Red Team Access in Anthropic's Cyber Verification Program. The documented procedure addresses cases where compromise or misuse of the grant is suspected, and the customer has to keep it maintained. This requirement is named Incident Procedure. A government entity meets it if it has a FISMA Authority to Operate with an annual independent Inspector General assessment against NIST SP 800-53, or is under an equivalent national scheme.